**Worked example: a capability table for a router that calls several Claude models**

A team runs a service that sends each request to one of several Claude models through the Claude API. The first version applied a single thinking setup to all of them. The redesign replaces it with a table that has one row per model and four columns, one for each thinking behavior below that Anthropic specifies by model.

| Column | Question to answer for each model |
|---|---|
| `thinking` values | What does this model do with each value of the `thinking` field? |
| Extended thinking | Does this model support it? |
| Earlier thinking | Which earlier thinking blocks does this model keep? |
| Progress updates | Does this model write them? |

The first column exists because `thinking`, the field that configures the feature, has values whose treatment is defined model by model. The router looks up the row before building a request.

The second column gates extended thinking. Support is stated per model, and where it exists the router must also obey the budget rules that govern extended thinking.

The third column feeds the context estimate. Thinking counts against the context window under documented rules, and models differ in the earlier thinking blocks that they keep, so the estimate for one conversation is computed for the model that will handle it.

The fourth column tells the interface what to expect. Since only some Claude models write progress updates, the model selected by the router determines whether a response can include them.

The team fills in each cell from Anthropic's per-model rules and never copies a row from a neighboring model.